**How to carry out the publish step of morning-plant-pulse**

The morning-plant-pulse skill in the Claude for Manufacturing plugin ends its overnight run by publishing one Operations Command Center dashboard per site. It gives Claude five steps, in this order.

1. **Find the dashboard.** Check the `## Dashboards` line on the Open work page, then run an `Artifact` `list` for the exact title "<Site>: Operations Command Center". Create the dashboard only if both find nothing. Repeat the lookup every time, since a scheduled run remembers nothing of earlier runs.
2. **Build the day record,** keyed `<site>_<YYYY-MM-DD>`, following `shared/contracts/pulse-day-record.md`. If an export is missing, mark it `data_complete: false`, name the gap, and leave the metrics null, never zero.
3. **Publish.** For an existing dashboard, `read` it, `query` `pulse_days`, `set` the day record, compute the trend in code from the stored records, and publish to the same `url`. On the first run, back-fill, publish with `capabilities: {db: {}}` and the fixed title, `batch` the records against the new URL, write that URL to the `## Dashboards` line, and `open` the dashboard.
4. **Render the short Operations page** after publishing, so it can link to the dashboard:

```
python3 -I <this skill's folder>/scripts/render_short.py --out pulse-output [--full-page-url <url>]
```

   The script writes `operations-short-<site>-<day>.html` and checks itself. A failed check writes nothing, and the reply says so.
5. **Report the outcome** as the run's last line. Say "updated" only if the publish returned a URL in this run. Otherwise save the page as `pulse-output/operations-<site>-<day>.html`, placing it in the reply only when no file can be written, and state "The dashboard was not updated: [reason]."